`subject_prefix` is one of the matchers on a federation rule in Anthropic's Workload Identity Federation, the feature that exchanges identity provider JWTs for Claude API tokens. Despite its name, it performs an exact match by default: a value such as `system:serviceaccount:prod:worker` matches only that subject. Ending the value with a trailing `*` turns it into a prefix match.